**Q: Where does the agent in the Long-Horizon Coding Agent Demo get its API key and GitHub token while it's running?**

It reads them at runtime from AWS Secrets Manager. The demo in anthropics/riv2025-long-horizon-coding-agent-demo uses three secret names. `claude-code/{env}/anthropic-api-key` stores the Anthropic API key, which is not needed if you are using Bedrock. `claude-code/{env}/github-token` stores the default GitHub personal access token (PAT), which serves as the fallback. `claude-code/{env}/github-token-{org}` is an optional PAT specific to one organization.

In each name, `{env}` stands for the environment name, and its default is `reinvent`. With that default, the fallback token lives at `claude-code/reinvent/github-token`.